Gross basis, invoice price, carry and net basis are the four quantities that Claude computes in step three of the `/analyze-bond-basis` workflow in the LSEG Financial Analytics Plugin. They are calculated once the cheapest-to-deliver (CTD) bond's analytics are extracted: coupon, accrued interest, DV01 (value change per basis point), duration, yield, and both clean and dirty price. The bond's identifier comes from the earlier `bond_future_price` call, and the tool that prices the bond is `bond_price`.